Yuki is building an internal page where clicking a model's bar drills down into that model's usage alone. She expected to need a translation table between display labels and filter values.

No table is needed with the Claude API's Get Token Usage By Dimension endpoint (beta; `read:analytics` or Admin API key). With `group_by[]=model`, each row's `group.model` is the model name in the form the `models[]` filter accepts, for example `claude-opus-5-5`. She can pass it straight into the drill-down request:

```
GET /v1/organizations/analytics/usage?starting_at=2026-05-01T00:00:00Z&models[]=claude-opus-5-5&group_by[]=product
```

The field is null unless `model` is in `group_by[]`. It can also be null on grouped rows that are not attributed to a specific model, such as code execution or some flat fees, so Yuki's chart has to handle a bar with no model name.